**Chat history under automatic context management**

Automatic context management, which runs on paid Claude plans when code execution is enabled, has Claude summarize earlier messages as the context window limit approaches. It does not discard the conversation. The full chat history is preserved, and Claude can reference it even after earlier portions have been summarized. Users may occasionally notice Claude "organizing its thoughts" in a long conversation, which is the feature at work.